Three tickets land in Hana's IT queue at a university research lab on the same morning. One engineer can't dictate to the coding assistant, another can't drive a session from a phone, and a third says a flag came back "not available." All three have reinstalled and suspect a broken build.

The likelier cause is configuration. In Claude Code, four capabilities are off by default and may be disabled by the organization's policy:

- sandboxing
- remote control
- scheduled cloud jobs
- voice

When a command or flag returns "not available," the admin has likely not enabled it for the workspace. Hana can tell the engineers that the question belongs with the workspace admin, who can say whether the capability has been enabled or is disabled by policy. Each engineer can also run `/help` in Claude Code to see what the session actually offers.